A touring orchestra's packing-list app builds its question to the Claude API from a template: ask about the first city, then tack on each extra stop as an afterthought. The developer would like the forecasts requested together.

Rewording the user message encourages parallel tool calls, which are several tool calls in a single response. Targeted prompting like this makes them more likely on all Claude models. Swap the add-on phrasing for one combined request, or name the behavior outright:

```text
Instead of:
"What's the weather in Paris? Also check London."

Use:
"Check the weather in Paris and London simultaneously."

Or be explicit:
"Please use parallel tool calls to get the weather for Paris, London, and Tokyo at the same time."
```

For the template, that means joining all the tour cities into one sentence with a word such as "simultaneously" or the phrase "at the same time."